# Timeline of a large scVI integration run

This is the order of work for more than 100k cells when following the scvi-tools skill of Anthropic's bio-research plugin, which uses the unsupervised scVI model to remove batch effects from single-cell RNA-seq data. The sequence of stages is the one in the skill's `integrate_datasets` pipeline function. The training arguments come from its separate tip for large datasets, since the function itself trains scVI with `max_epochs=200`.

**First, assembly.** Each dataset receives its batch label, `sc.concat` merges them, and the counts are kept in `adata.layers["counts"]`.

**Second, gene selection.** Highly variable genes are chosen with the batch taken into account, and the data is cut down to them.

```python
sc.pp.highly_variable_genes(
    adata,
    n_top_genes=2000,
    flavor="seurat_v3",
    batch_key="batch",
    layer="counts"
)
adata = adata[:, adata.var["highly_variable"]].copy()
```

**Third, training.** At this scale the skill says fewer epochs are needed, and it suggests larger batches, less validation data and early stopping.

```python
model.train(
    max_epochs=100,
    batch_size=256,
    train_size=0.9,
    early_stopping=True
)
```

**During training.** Two failures have listed remedies. Divergence is traced to a learning rate that is too high, and the fix is a lower rate with a larger `batch_size`. A NaN loss is traced to bad data and calls for a check for all-zero cells or genes.

**Last, the embedding.** The latent representation goes into `obsm`, and the neighbor graph, UMAP and Leiden clusters are computed from it.